**Q: Could someone show me what an `anthropic_access` payload looks like? I want a fixture for unit tests.**

Here is a sample Access Transparency event from the Compliance API Activity Feed, recording Anthropic's safety review of one message:

```json
{
  "id": "activity_013b013744txqZtFHLUaRqLr",
  "type": "anthropic_access",
  "created_at": "2026-06-08T17:12:09.812446Z",
  "accessed_at": "2026-06-08T17:12:06.478035Z",
  "organization_id": "org_0910d9133038914eta7i3vt",
  "actor": { "type": "anthropic_actor", "email_address": null },
  "resource_details": { "type": "message", "id": "msg_1234ABCD" },
  "accessor_department": "Safeguards",
  "reason_code": "safety_review",
  "organization_uuid": "5b236db4-3fb4-4bf3-a560-b5e266038a15",
  "transparency_log_leaf_index": 41
}
```

The `Safeguards` team viewed message `msg_1234ABCD` under reason code `safety_review`, and the event sits at zero-based position 41 in the organization's transparency log (beta). Four defined fields don't appear in this sample: `resource_details.parent`, `workspace_id`, `workspace_uuid` and `user_profile_id`. That makes it a useful fixture for testing missing fields, but add a second one that includes workspace and user profile IDs, since other events can carry them.